A product manager for a customer-feedback analyzer built on Claude is drafting a savings forecast. He has found measured figures about Claude cost levers and plans to paste them into the forecast as the expected result for his app.

Those figures serve a narrower purpose. Numbers given for an eval-driven cost-reduction search reflect measured behavior on representative benchmark evals, apart from those marked as practitioner reports. They are stated so that a team can anticipate the shape of results, and they do not promise what a particular app will see.

The rule is always to re-measure on the app's own eval, the scored test of its output quality. For the feedback analyzer, that means running each candidate configuration against the team's graded comments and recording cost and score. He should first check prompt-cache health, including a nonzero `cache_read_input_tokens`, since cache health gates the accuracy of those cost measurements.